`await` precedes each tool invocation in the Python that Claude writes for programmatic tool calling, a Claude API feature that runs on the code execution tool (`code_execution_20260120` or later). The tool appears as a function under its own name and receives a single dict of arguments. When the result is JSON, the code parses it with `json.loads`:

```python
status = await check_health({"endpoint": endpoint})
file_info = json.loads(await get_file_info({"path": path}))
```

The first line uses the result as it arrives, while the second turns it into data whose keys can be read.